A manufacturer's quality-inspection agents get their proxy tokens from an older OAuth server with particular tastes: it wants multipart requests, two scopes, an extra parameter, and a custom header.

A self-hosted Claude Managed Agents server with `inference.provider: gateway` and `inference.credentials.supplier: oauth_exchange` can shape its token exchange request to match. Under `inference.credentials.exchange`, `scope` takes scopes separated by spaces, and `encoding` is `form` by default or `multipart`. Two maps can be set only in the settings file: `params` holds up to 16 extra request parameters, and `headers` holds extra request headers for the token endpoint, with every value quoted.

```yaml
inference:
  credentials:
    exchange:
      scope: "models.invoke models.read"
      encoding: multipart
      params:
        plant: "north"
      headers:
        X-Client-Version: "0042"
```

The scope, parameter, and header names above are the manufacturer's own.